*From an engineer building a nightly job:* "I need to submit a Claude batch from Java and read the results back afterward. Which classes should I look at, and which package are they in?"

The Claude API Java SDK gives the Batch API its own package, `com.anthropic.models.messages.batches`. Its name extends `com.anthropic.models.messages` by one segment, so a wildcard import of the shorter name will not bring these classes in. Four types to start with:

```java
import com.anthropic.models.messages.batches.BatchCreateParams;
import com.anthropic.models.messages.batches.BatchResultsParams;
import com.anthropic.models.messages.batches.MessageBatch;
import com.anthropic.models.messages.batches.MessageBatchIndividualResponse;
```

General non-beta types such as `Message` and `Model` stay in the parent package, `com.anthropic.models.messages`, and need their own import lines.